# Five wrong assumptions about observing Managed Agents

Each claim below about Claude Managed Agents is false, and the correction follows it.

**"`session.usage` is a heartbeat."**
This event, which carries a session's cumulative usage snapshot, has no fixed interval. Idle transitions trigger it: the session sends one just before going idle, regardless of why it stopped, and one when a thread pauses at a session budget (the session's spend cap).

**"The session viewer has to be enabled, or works only with certain models."**
The viewer, the Claude Console's no-code view of a session's timeline and transcript, is always on for Managed Agents. Its status is beta on every model, and that holds for both the Claude API and Claude Platform on AWS. Managed Agents itself needs the beta header `managed-agents-2026-04-01`.

**"Transcripts disappear when a session goes idle."**
Sessions are stateful resources. A transcript persists until you delete it.

**"Managed Agents falls under zero data retention or HIPAA eligibility."**
For the endpoints `/v1/agents`, `/v1/sessions` and `/v1/environments`, Managed Agents is not eligible for zero data retention (ZDR). The exception is self-hosted Managed Agents under Legacy ZDR. It is not eligible for HIPAA, and that applies to every Managed Agents sub-feature.

**"Every service account in usage data is one that somebody in my organization made."**
Each workspace where sessions run gets one service account created and managed by Anthropic, with an ID of the form `svac_...`. You won't find it among the service accounts you create, nor in responses from the Admin API's service account endpoints.